# FAQ: where do the project ID and user profile ID go in a Bedrock EFS request?

These answers are for platforms that serve Claude through Amazon Bedrock with Enterprise Frontier Safeguards (EFS). Each end customer has a Bedrock project linked to a user profile, which identifies that customer to Anthropic.

**What does every EFS request need?** It goes to the `bedrock-runtime` endpoint in the project's Region and names the project plus the profile linked to it.

**What if an ID is left off?** A missing profile, or a different one, produces a 400 error. A missing project is quieter: the request can be served without EFS and with no error.

**Is the placement the same in every API?** No. Streaming versions follow the same rows.

| API | Project ID | `user_profile_id` |
| --- | --- | --- |
| Messages | `anthropic-workspace-id` header | Body |
| `InvokeModel` | `X-Amzn-Bedrock-ProjectIdentifier` header | Body |
| `Converse` | `projectIdentifier` in the body | `additionalModelRequestFields` |

**I call `client.messages.create` in the Anthropic SDK. Is that the Messages row?** It is the `InvokeModel` row, because the SDK's `bedrock-runtime` client calls `InvokeModel`. The workspace ID argument doesn't name the project. Install the latest SDK version and its Bedrock package, then write, in Python:

```python
from anthropic import AnthropicBedrock

client = AnthropicBedrock(aws_region="us-east-1")

message = client.messages.create(
    model="us.anthropic.claude-fable-5-2",
    max_tokens=128,
    messages=[{"role": "user", "content": "Hello"}],
    user_profile_id="uprof_011CZkZCu8hGbp5mYRQgUmz9",
    extra_headers={"X-Amzn-Bedrock-ProjectIdentifier": "proj_abc123def456"},
)

print(message.content)
```

**And in an AWS SDK?** Pass the project ID as `projectIdentifier`.

**Can I use an application inference profile?** Not on a request that names an end customer's project.